**Does a pause between requests cost Claude its sandbox?**

A gap of an hour, a night or a week between two Claude API requests does not by itself make Claude's sandbox unusable. Suppose an analyst stops on Friday and sends a follow-up on Monday. Roughly 5 minutes into the idle period, the code execution tool checkpointed the container, and Monday's request restores it by carrying the container ID. This works only inside the 30-day window that opened when the container was created; past that, the ID returns an error.